**Setting rules for dozens of tools at once**

Devon administers Claude Desktop on 3P for a sales team. The remote CRM connector he deployed exposes a long list of tools, and he has been typing a permission for each by hand.

In Claude Desktop 19.28495.1 or later, the in-app configuration window shortens this for a remote managed MCP server, a connector deployed by an administrator. Clicking **Test this connection** sorts the server's tools into **Read-only tools**, **Write/delete tools**, and **Other tools**. The grouping follows how the server itself marks each tool.

Devon picks **allow**, **ask**, or **blocked** beside a group, for example **allow** for read-only tools and **ask** for write/delete tools. That choice writes a row in the entry's `toolPolicy`, the per-tool permission setting, for every tool in the group. The rows cover only the tools that the server lists at that moment.